An "Always allow" saved login lets a Claude scheduled task that uses the cloud browser sign in to a website after you approve it for that task, and later runs usually don't ask. Claude asks for approval again if you edit the task or the login, log out of all devices, or haven't used Claude in about 45 days. Saved logins are in beta and rolling out gradually on Pro, Max, and Ultra plans in the US.